**Could I host my authorization request at a URL on my server and point Claude's sign-in at it with `request_uri`?**

That won't work: `auth.claude.com` doesn't fetch an authorization request from a URL you host. This is exactly why the discovery document for signing in with Claude (beta) reports `request_uri_parameter_supported` as `false`.

The `request_uri` parameter has one valid use, which follows a pushed authorization request (PAR). You send the authorization parameters in the body of a request to the PAR endpoint, `https://auth.claude.com/v1/oauth/par`, and it returns a `request_uri` value. Put that returned value in the authorization URL. Despite the `false` flag, PAR works normally. If you make a standard authorization request without PAR, don't send `request_uri` at all.